A property management firm froze an agent that was filing wrong tickets in its maintenance system. Now the database must go back to an earlier backup, and the developer figures that keeping sandboxes off will block any further tickets until he freezes the agent again.

That leaves a gap on self-hosted Claude Managed Agents. The restore undoes the pause if it came after the backup, and unfinished turns can restart as soon as the servers start, along with their model calls and MCP calls. The servers have to be running before he can pause the agent again, so those calls can happen in the meantime.

If the agent must not use its vault credential for the maintenance system even for a few minutes, he revokes that credential at the service that issued it, and he does so before restoring the backup.